Competitive & Market and Scenario Analysis are the two-chart groups in the required chart set of the initiating-coverage skill, part of Anthropic's anthropics/financial-services repository. Competitive & Market consists of chart_17, Market Share Breakdown, and chart_18, Competitive Benchmarking. Scenario Analysis consists of chart_13, Operating Metrics Dashboard, and chart_14, Scenario Comparison, which covers the Bull, Base and Bear cases.